Final actions stay outside the agents' hands in this design: the host completes a purchase, and a person approves each merchant write before it leaves its staged state. `checkout` only renders the cart, so no order is placed and no card is charged, and no live listing is altered either. That is how Claude Commerce Agents (anthropics/commerce-agents) works, and it leaves business rules, authorization and compliance for each deployment to supply.